**Is `daily_adoption_rate` in Claude's analytics summaries a 0-to-1 fraction that I should multiply by 100?**

No, it is already a percentage. The Claude API's Get Activity Summaries endpoint (`GET /v1/organizations/analytics/summaries`, Claude Enterprise plan, `read:analytics` scope) expresses adoption as the share of assigned seats with activity, where DAU, WAU and MAU are daily, weekly and monthly active users:

- `daily_adoption_rate`: `DAU / assigned_seat_count * 100`
- `weekly_adoption_rate`: `WAU / assigned_seat_count * 100`, over a rolling 7 days
- `monthly_adoption_rate`: `MAU / assigned_seat_count * 100`, over a rolling 30 days

With 200 assigned seats and 50 daily active users, for instance, the daily rate is 25. All three rates are null when the response is scoped to an RBAC group.